**My school's copier only does black and white. Will handouts from the Claude for Teachers lesson planning skill survive that, or do they rely on color?**

They are meant to survive it. In Anthropic's `k12-lesson-plan-creation` skill (repository anthropics/k12-teacher-skills), the rendering guide `claude-artifact.md` assumes that Design pages, the US-Letter pages a teacher edits in Claude and exports as a PDF, will be printed in black and white and often photocopied. Color may appear, but nothing may depend on it. The guide requires a plain white background (#ffffff) on every page and a print margin. Titles and table headers must be dark text, never white text on a filled bar, because that bar photocopies as a black block.